**My understanding is that Claude Code takes one slash skill per message. I have two skills that should both apply to the same request. Do I have to send two messages?**

No. At the Claude Code terminal prompt, a single message can begin with several skills (a skill is a prompt handed to Claude, invoked with a slash name). List them one after another at the start, then write your request:

```
/skill-a /skill-b do XYZ
```

Claude Code loads both `skill-a` and `skill-b`, and each of them receives the trailing text, `do XYZ`, as its arguments. The limit is six skills chained in one message, so your two fit comfortably.